Which prompts in last night's Claude batch were turned down by a safety classifier? Answering that in Python requires a Message Batch that has already ended, its ID, and a filter on two fields of each result entry. A refusal has type `succeeded` together with stop reason `refusal`. The entries come from the Anthropic SDK call `client.messages.batches.results(batch_id)`.

```python
refused_ids = [
    entry.custom_id
    for entry in client.messages.batches.results(batch_id)
    if entry.result.type == "succeeded"
    and entry.result.message.stop_reason == "refusal"
]
```